Priya maintains a code-formatting plugin for Claude Code and marks each release by typing a git tag by hand. Last month she tagged a version that was in the plugin's manifest but not yet in the team's marketplace listing, so the two files disagreed.

Claude Code has a shell command for this step, run outside a session:

```bash
claude plugin tag [path] [options]
```

It creates an annotated git tag named `<name>--v<version>` for a plugin release. A plugin called `formatter` at version 1.0.0 gets the tag `formatter--v1.0.0`, with two hyphens before the `v`. Before it tags, the command checks that the plugin's `plugin.json` and any marketplace entry that lists the plugin agree on the version. That comparison is the one Priya skipped when she tagged by hand.